Restarting servers and rewriting DNS records are everyday jobs for a hosting company's operations agent, which runs on the Claude API. An engineer wants to rerun last week's requests with less reasoning to see what could be saved, and notices that each rerun would restart those servers again.

Rerunning a sample at each `output_config.effort` level is an effort sweep, available on models that expose an effort parameter, and it has a side-effect gate. If replaying a request executes tools that mutate real state, the replay is first pointed at a scratch environment, or those tools are replaced with stubs. Here that means test machines, or a restart tool that changes nothing.

Where neither can be arranged, the engineer sweeps only the requests that are safe to replay, such as read-only status lookups, and says so in the report. A sweep is never worth a production mutation.